**`@modelcontextprotocol/ext-apps` version for downloads**

`@modelcontextprotocol/ext-apps` is the package from which an MCP App, an interactive UI that an MCP server renders in Claude, imports the `App` class. Its `app.downloadFile` method, which saves a file to the user's device, requires version 1.1.2 or later of the package.

```ts
import { App } from "@modelcontextprotocol/ext-apps";

const app = new App({ name: "Shopping list", version: "1.0.0" });
await app.connect();
```

The `version: "1.0.0"` value in this TypeScript snippet describes the app itself. The 1.1.2 minimum concerns the installed package.